**Which content block types can go inside a browser tool result?**

Three: `text`, `image` and `browser_state`. This applies to results that answer member calls of the browser use toolset on the Claude API (`browser_toolset_20260801`), where members are the individual tools such as `read_page` and `screenshot`. A `text` block carries things like acknowledgments, page text or accessibility trees. An `image` block carries a screenshot or zoom image. A `browser_state` block is the structured report of open tabs and state changes.

A block of any other type makes the API return `invalid_request_error` before Claude runs. The allowed types can be combined on many members; a `screenshot` result, for instance, can hold the image, a short text block and a `browser_state` block together.